# Design Note: Console or Admin API for the EFS Storage Step

**Context.** A company offering Enterprise Frontier Safeguards (EFS) to customers on Claude Platform goes through a one-time setup: accept terms, check access, connect a bucket, then create the workspaces for customer traffic. Because certain settings cannot be reversed, the plan keeps that order. This note compares the two ways to connect the bucket. It does not apply to Amazon Bedrock, where offering EFS has its own procedure.

**Option 1: Claude Console.** The admin opens the Data retention page (platform.claude.com/data-controls/retention) and selects **Organization** at the top. Under **Storage destinations**, the **Connect storage** flow leads through the connection, and it is followed together with the cloud team. A customer-managed key, if the company uses one, is created and registered as well.

**Option 2: Admin API.** The bucket and workspace steps follow the Admin API procedure for customer-owned storage. Three details govern this route:

| Item | Setting |
| --- | --- |
| Credential | The one for authenticating requests in that procedure, which differs from the onboarding-call credential |
| Bucket registration | Sent without a user profile ID |
| Customer-managed key, if used | Created and validated, with the attach step left undone at this stage |

**Common to both options.** Some of the work takes place in the company's cloud account whichever route is taken, following the setup for customer-owned storage. An Organization Admin performs the step in the organization that carries the customers' traffic.